**Where should the session run?**

Two Claude Code setups involve both your computer and somewhere else, and the location of the session tells them apart. If the session should stay in the cloud and use a folder on your machine, connect your computer to the cloud session, which works through Claude Desktop. If you want the session running on your computer while you reach it from other devices, the feature you need is Remote Control.